A solar installer's design assistant was tried on several Claude models. On Claude Fable 5, homeowners miss more of the notes about finished shading studies, although the application answers every pause with the wording that Anthropic suggests.

The studies run as async tools on the Claude Messages API. Claude calls the `wait` tool when it has nothing else to do or say, and the application answers that call. The text recommended for that answer makes it more likely that the application gets Claude's reply or report. It helps less on Claude Fable 5 than on the other models.

Adding a tool that sends the user a message, such as the sample `send_to_user` tool, also improves the odds. Neither measure is a guarantee, even in combination: Claude can still write text and then call `wait`, and some models can return that text as an empty `thinking` block.